A furniture-repair marketplace writes estimates overnight in a scheduled job, while workshop owners are asleep. The developer wants workshops to pay for their own Claude usage but worries that every estimate would wait until an owner wakes up and clicks yes.

With Linked billing, a Claude Platform OAuth feature, no such wait exists, because a customer approves the app a single time. That approval creates a connection, a tie between the workshop's Claude organization and the app, and it lasts until the workshop or the developer ends it. Once the back end has exchanged the one-time code for the connection ID and OAuth tokens, Anthropic can bill the workshop's organization for requests the back end makes for it. The workshop's organization must pay Anthropic directly. Claude Platform OAuth is in beta and might not be suitable for production use.